The signing endpoint at a city transit agency admits only callers that present a client certificate, and its own certificate comes from the agency's private authority. A developer's timetable-help agents depend on that endpoint for model-proxy access.

On a self-hosted Claude Managed Agents server with the `gateway` provider and the `oauth_exchange` supplier, this endpoint is the assertion callback: the HTTP service that returns a signed assertion. The required `inference.credentials.assertion.auth.type` sets how the server authenticates to it. `mtls` requires `cert_file`, the client certificate's path, and `key_file`, its private key's path. The alternative, `bearer_file`, requires `token_file`, the path of a file holding a bearer token. The optional `ca_file` is a PEM file of the certificate authorities that the server trusts for the callback.

```yaml
inference:
  credentials:
    assertion:
      url: "https://signer.transit.example/assert"
      auth:
        type: mtls
        cert_file: /certs/client.pem
        key_file: /certs/client.key
        ca_file: /certs/transit-ca.pem
```